# Forum answer: does my shell environment affect a Compose upgrade of self-hosted Claude Managed Agents?

> I'm upgrading our Docker Compose stack to 0.20.0 from my everyday terminal, where `ANTHROPIC_API_KEY` is already exported. We also use `docker-compose.egress.yml` and a custom project name. Is there anything to set up first?

Yes. Three things need attention in the terminal where you run Compose commands.

First, clear the Anthropic variables. Docker Compose hands `ANTHROPIC_BASE_URL`, `ANTHROPIC_API_KEY` and `ANTHROPIC_AUTH_TOKEN` from your terminal to the Managed Agents server, and the server then uses those values for its model calls. Your exported key would end up there.

Second, a stack with extra Compose files needs all of its files named in `COMPOSE_FILE`. "All" includes `docker-compose.yml` itself and `docker-compose.override.yml` if you have one.

Third, export the custom project name as `COMPOSE_PROJECT_NAME`.

For your stack, assuming that it has no override file:

```bash
unset ANTHROPIC_BASE_URL ANTHROPIC_API_KEY ANTHROPIC_AUTH_TOKEN
export COMPOSE_FILE=docker-compose.yml:docker-compose.egress.yml
export COMPOSE_PROJECT_NAME="<your project name>"
```

> And when an upgrade item tells me to change a server setting, where does that go?

On Docker Compose, server settings go in `compose.config.yaml`. Edit the copy in the new release's Compose directory and leave the old one alone unless the item says otherwise, because the old release won't start with a setting that it doesn't support.

A colleague on Kubernetes would put the same setting under `server.config` in the server values file, `cma-server-values.yaml`. Upgrade items marked Kubernetes are different: they name chart values, which sit outside `server.config`.